The Business Associate Agreement (BAA) with Anthropic is a requirement for HIPAA readiness. Its effect on Enterprise Frontier Safeguards (EFS, beta) varies by platform. On two other platforms, having a BAA rules EFS out. On Claude Models on Google Cloud (Anthropic managed), a BAA alone is no barrier, although EFS still isn't covered by the BAA and an organization with HIPAA readiness turned on can't get EFS.